A hotel chain's analytics helper was assembled on Windows, with files called `docs/file1.md` and `doc2.md` and links written with backslashes. It is an Agent Skill, a directory with a `SKILL.md` instruction file and reference material, and the developer wants Claude to find the right file reliably. Claude moves through a Skill's directory like a filesystem, which makes paths and names important.

Paths should use forward slashes, as in `reference/guide.md`, even on Windows, since backslash paths cause errors on Unix systems. File names should indicate content: `form_validation_rules.md` says what is inside and `doc2.md` does not. Directories should be arranged by domain or feature, so `reference/finance.md` and `reference/sales.md` are good choices where `docs/file1.md` is a poor one. After renaming, the developer should send real requests and verify that Claude can navigate the new structure.